**Worked example: one ton of carbon through Charm Industrial's process**

The steps below trace a single ton of CO₂ from a field to a customer's certificate, using the account in Anthropic's case study of Charm Industrial, a carbon removal company that uses Claude.

1. **Biomass.** Plants capture carbon from the air. Charm uses agricultural and forestry residues containing that carbon, for example corn stover or wildfire mitigation thinnings.
2. **Conversion.** Specialized fast pyrolysis machines, or pyrolyzers, turn the biomass into stable, carbon-rich bio-oil.
3. **Storage.** The bio-oil is permanently stored in an underground well, with oversight from the Environmental Protection Agency.
4. **Records.** For this one ton, the case study says, Charm processes tens of thousands of data points across dozens of systems and hundreds of components. Head of Product Kevin Niparko gave pyrolyzer meter readings and truck scale tickets as examples of data that must be tracked and verified for carbon credit certification.
5. **Credit.** The ton corresponds to one carbon removal credit, a verified certificate for one ton of CO₂ permanently removed from the atmosphere.
6. **Sale.** A company seeking to offset its emissions buys the credit. Charm's customers include Google, JP Morgan and Stripe.

The buyer will never physically see the removal it paid for, but the removal can be tracked and measured. For that reason, the case study treats better data quality as important to trust. It also says that faster verification with Claude gets verified credits to corporate customers sooner, so they can meet sustainability commitments on schedule.